**Staying watchful while a URL-added connector is in use**

Once Claude is working through a remote Model Context Protocol (MCP) server that was added as a custom connector, it can act on the user's behalf inside an unverified service. Care continues after setup: the user keeps an eye on what Claude does in case an action has unintended effects, and reads tool approval requests closely. Trust in the server decides one choice in particular, as only a trusted server should get a click on **Always allow**.